A smart-home app has a button labeled "Set the scene" that is supposed to trigger its `set_lights` tool every time. The developer's older code names that tool as mandatory, and a fallback path demands that some tool, any tool, be called. On Claude Mythos 5.2, both paths return a 400 error.

The setting involved is tool choice. Claude Fable 5.2 and Claude Mythos 5.2 refuse the two values that force a tool call, a restriction carried over unchanged from Claude Fable 5.1:

```text
{type: "tool", name: "set_lights"}   400 error
{type: "any"}                        400 error
{type: "auto"}                       supported (default)
{type: "none"}                       supported
```

To fix the button, she switches both paths to `{type: "auto"}`, or leaves tool choice unset since that is the default. The only other accepted value on these models is `{type: "none"}`.